Cargo's definition of SemVer (semantic versioning) is the rule set behind the version numbers of the `anthropic` crate, the Anthropic Rust SDK for the Claude API. The definition is published at https://doc.rust-lang.org/cargo/reference/semver.html. One warning goes with it: the SDK is in beta, so a minor release before version 1.0 can include breaking changes.